**Questions and answers: how technical is Travis Bryant's Claude Cowork setup?**

Travis Bryant is Anthropic's Head of US Mid-Market GTM and is responsible for 4,000 accounts. These answers reflect his own account of using Claude Cowork.

**Did he try Claude Code?**
He tried it, but he never got comfortable working with the terminal. Bryant says Claude Cowork "wraps the same engine in an interface I can work in", and that with it he finally had a way to hand off work and trust it would be done.

**Did scoring thousands of accounts require technical prompts?**
Bryant says none of them were technical. He told Claude which dimensions to score on, ran a test territory, checked the output, adjusted the weights and ran the next territory. A weight change was an ordinary sentence, such as "I think D4 is probably weighted a little heavy; bring it down a bit".

**Where does most of his saved time come from?**
He attributes most of it to about 90 minutes of small daily wins, which he also calls micro-optimizations. One skill, run each morning by a scheduled task, checks his Google Calendar and books a conference room for any external meeting without one. Another assembles a brief before each customer meeting, using spend from BigQuery and pipeline status from Salesforce.

**What does he suggest for larger work?**
He recommends running big strategic projects as overnight Claude Cowork routines and refining the prompt the next morning if needed. In his view the shape of the 4,000-account scoring run also suits TAM (total addressable market) sizing, account research, comp benchmarking and anything historically deferred because no team had the hours.